To keep track of a dozen environments, the platform engineer at a ticket-resale marketplace maintains a spreadsheet with one row per Claude workspace. One column records where each workspace stores its data. For the workspaces on Claude Models on Google Cloud (Anthropic managed), the Claude Console shows no value to copy, so those cells are still blank.

The column corresponds to workspace geo, which governs where data sits at rest and where endpoint processing occurs. On Claude Models on Google Cloud (Anthropic managed), the **Workspace geo** field is absent from the Console because the setting can't be configured there. The value is nonetheless known: every workspace on that platform has `"us"` as its workspace geo. The engineer can enter `"us"` in each blank cell, and no permission request or hidden menu will reveal another option.